# Reference by model family: where Messages API threshold compaction is listed

Threshold compaction (beta) summarizes older context once a request's input reaches a token threshold. This reference starts from the model and covers five platforms: the Claude API, Amazon Bedrock, Amazon Bedrock (bedrock-runtime), Claude Platform on AWS, and Claude Models on Google Cloud (Anthropic managed).

**Claude Fable.** Versions 5.1 and 5 are supported on all five. Version 5.2 is supported on four and is missing from Amazon Bedrock.

**Claude Opus.** Versions 5.5, 5, 4.8 and 4.7 work everywhere in this set. Opus 5.6 and Opus 4.6 are listed on every platform other than Amazon Bedrock.

**Claude Sonnet.** All five list Sonnet 5.5 and Sonnet 5. Amazon Bedrock is again the exception for Sonnet 5.6 and Sonnet 4.6, which the other four support.

**Claude Haiku.** Haiku 5.5 has full coverage across the five.

**Claude Mythos.** Support varies most in this family, and Claude Platform on AWS lists none of it:

- Mythos 5.2 is on the Claude API, bedrock-runtime and Google Cloud (Anthropic managed).
- Mythos 5.1 is on those three and on Amazon Bedrock.
- Mythos 5 is on the Claude API, Amazon Bedrock and Google Cloud (Anthropic managed), but not on bedrock-runtime.
- Mythos Preview is on the Claude API only.

**Which API.** The two Bedrock offerings provide the feature through the Messages API alone. The Claude API, Claude Platform on AWS and Google Cloud (Anthropic managed) also compact in Managed Agents (beta), with their same models plus Claude Haiku 4.5.